A procurement lead at a logistics company is about to sign up for Claude for Work. Her vendor form has a box asking which independent security and compliance standards the supplier holds, and she wants a complete answer rather than fragments gathered from sales emails.

Anthropic maintains four compliance credentials for its commercial products, a group that includes Claude for Work and the Anthropic API. She can enter them as follows:

- HIPAA-ready configuration, with a BAA available
- ISO 27001:2022 (Information Security Management)
- ISO/IEC 42001:2023 (AI Management Systems)
- SOC 2 Type I & Type II

This list is stated for the commercial products. Consumer plans such as Claude Free, Pro and Max are covered separately. If the form also asks for supporting paperwork, she can request copies of the compliance documentation through Anthropic's Trust Portal.